Ingrid manages log collection for a newspaper and is asked to capture every allow or deny decision from a new Python endpoint. She needs to know where those records go and what they contain.

The Claude Tag gateway sample (anthropics/claude-tag-wif-gateway-sample) writes one JSON line per authorization decision to standard error, through Python's `logging` module, under the logger name `gateway.access`. Accepted requests log at INFO with the verified subject and the principal it mapped to. Rejections log at WARNING with a reason. The token is never written.

If the process already configures logging, as Ingrid's does, the gateway adds no handler of its own. Its lines go through the existing handlers, with the `gateway.access` logger set to INFO, so she looks for that logger name in the output her handlers already produce.